A contracts attorney at a publishing company finds a clause saying that an AI vendor's suppliers carry "equivalent obligations." He is ready to mark the issue resolved.

Finding the clause is not the end of the check under the `vendor-ai-review` skill in Anthropic's claude-for-legal repository. The clause is flow-down language, wording that extends a vendor's commitments to its subprocessors, and when it is present the skill tells Claude to do three things. Claude is to quote it. Claude is to verify that it covers the specific flagged term, since a clause on confidentiality, for example, is a different matter from one on training. And Claude is to flag whether it is enforceable, asking "who can enforce it — you, or only the intermediate vendor?"

If coverage turns out to be only partial, the skill still flags a gap, rated 🟡. The attorney reviews the draft and decides.